**Why a session is missing when Claude lists Claude Desktop sessions**

A session can be absent from Claude's answer because it is archived and you didn't request archived ones, or because it falls outside the 20 with the most recent activity, which is the default scope. The session where you posed the question is always left out. These limits apply when Claude lists your other sessions in the Code tab of Claude Desktop.